**Does Claude Duet for Mac get my microphone and camera just by being installed? And if I say yes to something, where can I take it back?**

Installing the app doesn't grant that access. macOS asks you before Claude Duet for Mac sends notifications or uses your microphone, camera, photos, location, calendars, or reminders.

You change these permissions in macOS System Settings. There are two places to look: System Settings > Privacy & Security and System Settings > Notifications. If you allowed the microphone for a call and later change your mind, or you want to stop notifications, adjust it there.